A solo developer's sports recap generator calls the Claude API, and her only test is reading a few recaps before each release. She has fixed the model and effort, and wants many prompt wordings tried automatically to find a quicker one.

The subcommand for that is `/claude-api hillclimb` with the goal "Cut latency", but it tries wordings against the project's eval. With no runnable eval it has nothing to test them against, so the eval comes first. `/claude-api build-eval` helps build one:

```
/claude-api build-eval
/claude-api hillclimb
```

If she can't build an eval now, `/claude-api latency-optimize` can still profile the code, list options and propose diffs, since none of those need one. It suggests the cheapest check she would accept, such as old and new outputs side by side. Nothing is called a win, and any unchecked change that she ships carries the label "quality not checked".